A band-name generator keeps a "wildness" dial that adjusts how random Claude's suggestions are. Before moving the app to Claude API version `2026-10-21`, its developer asks which of the dial's settings will survive.

None will. Version `2026-10-21` accepts no `temperature`, `top_p` or `top_k` on any model, and sending one returns a 400 error, so all three must be removed from the request. Version `2023-06-01` accepts them within limits that depend on the model and on whether thinking is on. Claude Haiku 4.5 without thinking, for example, takes `temperature` from 0 to 1, but with thinking it takes only 1. Claude Opus 4.7 takes only 1 in either case. Any value outside what the version and model accept returns a 400 error, so the dial's code has to check both before sending a sampling parameter.